Planning a batch of product videos, a freelance marketer needs 1080p deliverables and has an idea: generate everything at 720p, then enlarge it afterwards. Would the result look as good as generating at full resolution from the start?

The QuickDesign skill advises against this shortcut. It says its Topaz upscaling model, `topaz-video-upscale`, should not be used as a substitute for generating at 1080p in the first place. The reason it gives concerns quality: in most cases, Seedance R2V (Seedance's reference-to-video generation) at 1080p produces a cleaner master than a 720p generation followed by a Topaz upscale. The skill's wording is "in most cases", so it is stated as a general tendency. For this marketer, the advice is to generate at 1080p directly.